**How an investment firm extends its edge with Claude**

Anthropic's guide "The AI investment firm" starts from the observation that most investment firms now use AI. What separates the firms that get the most from it, the guide says, is that they organize their work around six best practices. They record baselines, test agents on the team's work, write down methods as skills, redesign roles for human-agent work, have Claude write the code for calculations that must be exact, and switch to a new model once it matches the current one on evals.

The reasoning begins with what a firm already has. Its edge lies in three places: proprietary data, house methods and the judgment of its senior people. The limit is time, since senior people have only so many hours. When they write down how they work, Claude can apply their methods to more names, deals and decisions than they could cover alone, and it can draw on more sources for each one.

The written form of a method is a skill, which the guide defines as a set of instructions that Claude follows much like an employee would. How a senior person builds a model or clears a break can be recorded this way. After that, the whole team can work from the skill, and the firm can improve it over time.

Skills are one of four requirements. The guide also lists connected data, evals (scored tests of the agent's work) and a memory of past work. These four assets belong to the firm, and teams refine them in the course of their work. Each new model starts from everything the firm has built.